**How to find server-to-server OAuth implementation details with the Zoom plugin for Claude**

These steps apply to the partner-built Zoom plugin in the anthropics/knowledge-work-plugins repository on GitHub, a Claude plugin for planning, building and debugging Zoom integrations.

1. Install the `partner-built/zoom-plugin` directory as a local Claude plugin. Its manifest is at `.claude-plugin/plugin.json`.

2. Settle the authentication design. The plugin provides slash workflows, which are explicit commands implemented as skills under `skills/`. The `/setup-zoom-oauth` workflow is described as the way to "Choose the auth model, scopes, and redirect flow for a Zoom app".

3. Open `skills/oauth/examples/s2s-oauth-basic.md`, the `oauth` skill's basic example for S2S (server-to-server) OAuth. Do not expect a snippet to copy, because the file has no code in it. Its only instruction is to consult another file in the skill and the official Zoom samples for implementation details.

4. Follow the internal reference. The example links to `../concepts/oauth-flows.md`, that is, `concepts/oauth-flows.md` within the same `oauth` skill.

5. Turn to Zoom's official sample repositories, which the example lists as GitHub links. The two with server-to-server in their names are `zoom/server-to-server-oauth-token` and `zoom/server-to-server-oauth-starter-api`. The remaining two on the list are `zoom/oauth-sample-app` and `zoom/user-level-oauth-starter`.

If the integration breaks later, the same plugin offers a separate workflow, `/debug-zoom`, for triage.